**Finding out which email-agent actions ran**

To check which one-click actions ran in the Claude Agent SDK's email-agent demo (anthropics/claude-agent-sdk-demos repository), or to debug one that misbehaved, read the execution logs. Actions are the executable buttons in the demo's chat, such as a payment reminder to ACME Corp. The Actions Specification (v2) calls for every execution to be recorded, which gives both an audit trail and material for troubleshooting. The records are kept in JSONL format under `agent/custom_scripts/.logs/actions/`, in date-named files that follow the pattern `.logs/actions/{date}.jsonl`.